`budget_tokens`, the thinking budget on the Claude API, affects prompt caching when its value differs from one request to the next. Cached messages miss. Cached tools and the system prompt can miss too, and whether they do depends on the model. A change to `thinking.type`, the setting for the thinking type, has the same result: a certain miss on messages and a model-dependent risk for tools and the system prompt.